The Stage column in the Deals tab of the crm-autopilot lightweight CRM, part of Anthropic's Small Business plugin, is kept to four values: New, Quoted, Won and Lost. The skill's rule is "Four stages, not eight." It reasons that owners without a CRM do not need a pipeline taxonomy (a detailed scheme for classifying deals); they need to know what to do next. It adds that more stages means more records sitting in the wrong one.